Gaps in an older chat export can be filled in one of two ways. With the rejected file IDs still on hand, retry them; without them, run the chat export again and download the absent files. Anthropic gave this advice on December 28, 2026. The gaps arose because IDs with the `claude_file_` prefix drew a 400 `Invalid claude_gen_file_id format` response until December 11, 2026, a bug in the Compliance API's generated-file metadata and download endpoints.